**Auto permission mode in Claude Code**

Auto is one of Claude Code's permission modes, which set what Claude can do without asking you. In Auto, a classifier reviews most actions in the background and blocks the risky ones instead of asking you. With Claude Code v2.1.283 or later, Auto is the built-in starting permission mode for interactive terminal and VS Code sessions. On earlier versions, it is the built-in starting permission mode only on Pro, Max, Ultra and Team plans.